`google-merchant-center` is one of the skills in Windsor.ai for Shopping Feeds, a plugin in the Claude marketplace. It analyzes and updates Google Merchant Center products through Windsor.ai. The skill is meant for cases where the user asks about their Merchant Center product feed or about Shopping results, for example clicks, impressions and CTR (click-through rate) by product.